Two sizes bound the Git data that a self-hosted Claude Managed Agents server moves by default: 2 GiB (`2147483648` bytes) for any one push, and 8 GiB (`8589934592` bytes) for everything that one server uploads and downloads for one session. Either can be lowered as far as `1048576` bytes, and the per-session figure can be removed with `0`. The per-push value is `git.max_push_bytes` (`CMA_GIT__MAX_PUSH_BYTES`), and the per-session value is `git.max_session_transfer_bytes` (`CMA_GIT__MAX_SESSION_TRANSFER_BYTES`).